For spending and consumption figures, a Claude Console (Claude Platform) organization has one API and a Claude Enterprise (claude.ai) organization has two. The one they share is the Usage and Cost Analytics API; the extra route on the Enterprise side is the Claude Enterprise Analytics API. Another capability open to either type through the Admin API, currently in beta, is the set of IP allowlist endpoints.